**Lab exercise: measure an image the way Amazon Bedrock's Claude limit does**

*Goal.* Learn which number to compare with the per-image limit when sending images to Claude through the Messages API on Amazon Bedrock or Amazon Bedrock (bedrock-runtime).

*Background.* Base64 is a text encoding that embeds an image in the request body. A Messages API image request on Amazon Bedrock must meet three conditions: the source is base64, each image is 5 MB or less once base64-encoded, and the whole request fits a lower total size. Amazon Bedrock (bedrock-runtime) sets the same three conditions. It offers vision for all models, but lists it through the Messages API only.

*Step 1.* Run this Python script on a large photo.

```python
import base64
from pathlib import Path

raw = Path("photo.jpg").read_bytes()
encoded = base64.b64encode(raw)
print("on disk:", len(raw))
print("encoded:", len(encoded))
```

*Step 2.* Decide which printed line matters. The second does, because both Bedrock variants measure the 5 MB limit on the base64-encoded image. The size on disk is the wrong figure to check.

*Step 3.* Repeat with several photos meant for one request and add up the encoded lengths. Each image can pass the 5 MB test while the group still exceeds the total request size, which is a separate limit.

*Step 4.* Name the platforms where each check applies.

| Platform | Lower request size noted | 5 MB (base64-encoded) per image noted |
| --- | --- | --- |
| Amazon Bedrock | Yes | Yes |
| Amazon Bedrock (bedrock-runtime) | Yes | Yes |
| Claude Models on Google Cloud (Google managed) | Yes | No |

The lower request size applies to three platforms, while the 5 MB figure is noted for two.